A marketplace tags newly uploaded product listings with the Claude API. The job sends one listing per request, one request after another, and it must finish before the morning catalog refresh. Lately it has been running late.

For a job whose finish time matters, two changes fit. Independent tasks can run concurrently instead of in sequence, and several items can be packed into one request where the task allows. Listings that are tagged independently of one another suit both. After the change, the job's time is bounded by the Claude API's rate limits, so the developer should look those up when planning.

Packing needs a quality check, because a request holding several listings changes what the model reads. The developer should run an eval, a test set that scores the output, and confirm the quality of each individual listing's tags.